To show whether incident volume moved and when, the metric is drawn as a rate, and a raw cumulative count is ruled out. Two forms are allowed: events/sec, or a per-bin figure whose bin-to-day conversion appears once in the caption. Where counts are plotted, 0 is the bottom of the y-axis. These instructions to Claude belong to the volume graph spec in `references/charts.md` of claude-tag-oncall, the oncall plugin for @Claude Tag.